Plugin hooks in Claude Code are registered when a session loads the plugin, and they fire on their events from that point on. They don't wait for anyone to use one of the plugin's skills or commands. The way to limit when a hook runs is to narrow its `matcher`. A `PostToolUse` hook with `"matcher": "Write|Edit"`, for example, runs after `Write` and `Edit` tool calls.